# Two files, one manifest: tracing where plugin metadata comes from

A catalog tool that reads plugins from a Claude Enterprise organization through the Plugins API sometimes shows metadata that is not in the uploaded `.claude-plugin/plugin.json`. The explanation can be a `SKILL.md` at the top level of the upload.

Such a file contributes when its frontmatter uses a manifest key, like `mcpServers` or `commands`, to declare plugin components. Consider an upload whose top-level `SKILL.md` declares `mcpServers`, with the other values shown here:

| Field | `plugin.json` | `SKILL.md` frontmatter | Outcome |
| --- | --- | --- | --- |
| `mcpServers` | not set | set | Merged into the manifest |
| `hooks` | not set | set | Left with the skill |
| `version` | set | set | The `plugin.json` value |
| `license` | not set | set | The frontmatter value |
| `description` | not set | 620 characters | First 500 characters |
| `displayName` | not set | `name` of 70 characters | First 64 characters of `name` |

Three rules produce the last column. The server merges the component keys along with `description`, `version`, and `license`, and excludes `hooks`. Any field filled in both places resolves to `plugin.json`. Text taken from the frontmatter is truncated: `name` turns into `displayName` at 64 characters, and `description` stops at 500. A display name that ends mid-word may therefore have come from a long skill name, and adding `displayName` to `plugin.json` overrides it.

The catalog tool needs one more allowance when it renders what a plugin contains. Component types are strings that may gain new values without notice, and so are `reach`, the scan fields, marketplace `source`, and error codes. The tool should handle a value it has never seen like any other unknown string and keep rendering.